# Briefing: The Zoom Plugin's In-Meeting Apps Guide

**Where it lives.** Anthropic's knowledge-work-plugins repository on GitHub contains a Zoom plugin under `partner-built/zoom-plugin`. It is a Claude plugin for planning, building and debugging Zoom integrations. One of its use-case guides is titled "In-Meeting Apps".

**What it covers.** The guide is about Zoom Apps that run inside the Zoom client while a meeting is under way. These apps appear within the meeting interface, where participants interact with them. Polls, games and collaboration tools are the examples it names.

**Skills involved.** Three skills are listed for this kind of build:

- `zoom-apps-sdk` is the primary skill.
- `oauth` covers authentication.
- `zoom-rest-api` covers server-side API calls and is optional.

**Kinds of app.** The guide sorts in-meeting Zoom Apps into five types: the sidebar app, the immersive app, camera mode, Collaborate and the background app.

**How an app is divided.** The architecture has two halves. The frontend runs in Zoom's embedded browser and uses the `@zoom/appssdk` package, calling methods such as `zoomSdk.config()` and `zoomSdk.getMeetingContext()`. When it needs the server, it sends a request with `fetch`, shown in the guide as `fetch('/api/data')`. The backend is built on Express/Node.js and has four jobs: OAuth token exchange, REST API calls, token storage (Redis) and business logic.